Running a self-hosted Claude Managed Agents server without its web console takes a settings change, because the console is on unless you disable it. Agents and sessions continue to work through the API once it is off. The change is this YAML in the settings file, followed by a restart of the servers:

```yaml
console:
  serve: false
```

Where a `console` section exists already, put `serve: false` inside it; otherwise add the whole section.